**New admin here. Our Claude Enterprise members suddenly see chat and Cowork merged. Can I undo that, maybe just for some people?**

Yes. What your members are seeing matches unified Claude, which brings chat and Claude Cowork together so that members no longer choose between them on web, desktop, and mobile. Anthropic turned it on by default for eligible existing Claude Enterprise organizations whose admins hadn't turned it on or off. As an admin, you can turn unified Claude off at either of two levels: for the whole organization, or for a role. If you want the change to cover everyone, use the organization level. To limit it to some people, turn it off for a role instead.